The educational insights in Anthropic's learning-output-style plugin are short teaching notes that Claude is instructed to give about implementation choices. They focus on specific implementation choices for the user's codebase, on patterns and conventions in the user's code, and on trade-offs and design decisions. The plugin's README adds that they cover codebase-specific details rather than general programming concepts.